# A conversation on a first day with self-hosted Managed Agents

Priya, new to the team, asked Tom how their Claude Managed Agents setup came together.

**Priya:** If the sandbox is ours, are we running the agent too?

**Tom:** Only its tools. Our environment has `config.type: "self_hosted"`, so bash, file operations and code execute in our container, while Anthropic's orchestration layer keeps the agent loop. Filesystem contents and the sandbox's network egress stay with us. Tool inputs and outputs do go to Anthropic's control plane so that the model can see results, and `web_search` and `web_fetch` run on Anthropic's servers.

**Priya:** How would I build another one?

**Tom:** In four steps. Create an environment with `config: {type: "self_hosted"}`, which gives you an `env_...` ID. Generate an environment key in the Console. Start a worker, the process that polls for work and runs tools, using either `EnvironmentWorker.run()` or `ant beta:worker poll`. Finally, create sessions with `environment_id=env_...`, just as you would for a cloud environment.

**Priya:** Can I kill our Python worker when I redeploy?

**Tom:** Cancel its task instead. On cancellation it stops the work item in flight and uploads changed memory files before it exits. Our script wires signals to that:

```python
task = asyncio.create_task(worker.run())
loop = asyncio.get_running_loop()
for signum in (signal.SIGINT, signal.SIGTERM):
    loop.add_signal_handler(signum, task.cancel)
with contextlib.suppress(asyncio.CancelledError):
    await task
```

**Tom:** Here `worker` is our `EnvironmentWorker` instance, and a `SIGINT` or `SIGTERM` starts that shutdown.